**My teammate swears every entry on the Linked accounts page can be refreshed, Azure included. True?**

Your teammate is mistaken. In Anthropic's Verification Portal, you refresh by opening an account on the **Linked accounts** page and clicking **Refresh**. The button appears only for an AWS account or Google Cloud project that you linked with the steps in "Link a cloud account". An Azure subscription doesn't have it, and neither does an account linked some other way. Where the button does appear, click it with care: a refresh verifies the account again and links its new Claude Platform organization to yours, and you can't undo that link yourself. Check for reasons to wait first.